`.addBeta()` is the Java SDK's way to supply a beta name to the Claude Skills API's beta namespace, `client.beta().skills()`. Its counterparts are `.add_beta()` in Rust, `Betas` in C# and Go, and `betas` in the other SDKs, including Python and TypeScript. On releases whose beta namespace no longer sends `skills-2025-10-02` (Java 2.59.0 and later, for instance), these options serve Skills features that are in beta. The Skills API as a whole is out of beta and requires no beta header.